Two teams at Nadia's software company have settled on a way of working with Claude, but much of it lives on individual laptops, and six more teams are about to start. Anthropic's article "The path to an AI-native SDLC" warns that without one standard, teams use different methods.

Its advice is to use the same intent format (an intent states what to build), the same review policy and the same approval gates for all teams. Inside those limits, teams choose how they work and propose changes to the standard. Leaders like Nadia should support the framework the first teams agree on and help new teams adopt it. To record what was learned where the whole company can use it, the article advises moving private laptop setups into shared skills, plugins and managed settings.